**Q: My MCP proposal is only Informational. Can Core Maintainers review it any time of year, or is there a window?**

The window applies to you too. SEP-3398, the Model Context Protocol (MCP) release cycle proposal accepted on 2026-10-14, sets a Core Maintainer review window for all four SEP types: Standards Track, Extensions Track, Process and Informational. It opens 6 months before a specification release and closes at soft freeze, 2.5 months before release, when scope is frozen. Scheduled pre-reviews and formal reviews both happen inside that period.

Submitting is a different matter. You can add a proposal to the SEP review queue throughout the year, even while the review window is closed.